**The follow-up request in Claude tool use: three messages**

The follow-up request is the Claude API call that returns a tool's result. Its `messages` hold the full history in order: the original user message, the assistant's previous `response.content`, and a user message with the `tool_result` block. Anthropic's Python tutorial also repeats `tools` and `tool_choice`.

```python
followup = client.messages.create(
    model="claude-opus-5-6",
    max_tokens=1024,
    tools=tools,
    tool_choice={"type": "auto", "disable_parallel_tool_use": True},
    messages=[
        {"role": "user", "content": original_request},
        {"role": "assistant", "content": response.content},
        {"role": "user", "content": [{"type": "tool_result",
            "tool_use_id": tool_use.id, "content": json.dumps(result)}]},
    ],
)
```